**Cyera's Claude Cowork Rollout, Stage by Stage**

This sequence follows Anthropic's case study of Cyera, a cybersecurity company with about 1,500 employees.

**Stage 1: Engineers adopt Claude Code.** Most of the R&D organization was using Claude Code, and engineers tried to teach go-to-market leaders to install it. The majority got stuck at the command line. According to Joe Tustin, Principal Technologist for Applied AI, running commands and reaching Snowflake through an API made non-technical staff uncomfortable.

**Stage 2: Data mapping.** With Claude Cowork chosen as the tool for business users, the team mapped its data before rollout. The exercises established which systems Claude would connect to, which of them held production data, and how Cyera would maintain observability. Tustin described the work with each system's system and business owners, covering what people wanted to use it for, what data they needed and how Claude could access it, as "a huge unlock."

**Stage 3: Pilot.** A brief pilot let the team iterate on feedback from cross-departmental leaders.

**Stage 4: Company-wide launch.** Cyera's AI team brought Cowork to the entire company in 17 days. It supported adoption with a full day of livestreamed demonstrations, office hours twice a week, and 20 sessions dedicated to specific departments. Close partnership with the data and RevOps teams also helped.

**Stage 5: Routine use.** The case study reports 88% weekly active usage of Claude Enterprise across the roughly 1,500 employees, newest hires included. VP of AI Steve Klementowski gave one illustration: "We had someone three weeks into the job respond to a 60-page RFP using Claude to give it an initial pass." An RFP is a request for proposal.